A travel-booking chatbot has one helper function that builds every request. To prime the cache when a worker boots, the developer calls that helper with output length zero, and some configurations come back as errors.

This priming call is a Claude API cache pre-warm: `max_tokens: 0` writes the prompt cache at the `cache_control` breakpoint and returns empty content. The API answers with an `invalid_request_error` when `max_tokens: 0` appears with any of these:

- `stream: true`
- `thinking.type: "enabled"` (extended thinking, accepted only on Claude 4.6 and earlier models and on Claude Mythos Preview)
- `output_config.format`
- `tool_choice` of `{"type":"tool"}` or `{"type":"any"}`
- placement inside a Message Batches request

The pre-warm needs its own path through the helper that leaves these options out and sends a standalone request. Adaptive `thinking` and `effort` values should stay identical to those of the real traffic.